On Monday one setup won Henrik's comparison test, and on Tuesday, with nothing changed, its neighbor did. He maintains a support-ticket agent on the Claude API for a software vendor and has been running each setup once.

The flip is expected, because agent loops are nondeterministic. The remedy is repeated eval trials, meaning several runs of the same scored tasks per configuration. For a production workload, the Claude Cookbook's "Cost Optimization on the Claude API" (August 9, 2026) advises running enough trials to shrink the error bars until adjacent configurations stop trading places between runs.

Its saved run shows the spread on a ten-claim eval. Haiku scored 7/10 and then 4/10 with identical settings, and Sonnet at low effort scored 9/10 and then 8/10 while missing different claims. Henrik should keep adding trials per configuration until his ranking holds steady, and choose only then.